`BetaManagedAgentsMcpToolsetParams` is the beta class in the Anthropic Java SDK that gives a Claude Managed Agents agent the tools of an MCP server. It is added with `.addTool(...)` on `AgentCreateParams.builder()`, next to the `.addMcpServer(...)` declaration. Its `mcpServerName` matches the `name` of the declared server, which is `github` in both places below.

```java
var builder = AgentCreateParams.builder()
    .addMcpServer(BetaManagedAgentsUrlMcpServerParams.builder()
        .name("github")
        .url("https://api.githubcopilot.com/mcp/")
        .build())
    .addTool(BetaManagedAgentsMcpToolsetParams.builder()
        .mcpServerName("github")
        .build());
```